A platform engineer wants to try out a purchasing agent on historical records and later point it at live systems. She also worries that the setup used for testing will differ from the one used after launch.

Two pieces of the production-ready stack in Anthropic's article "Don't let infrastructure slow down your agent build" address this. The first is an MCP gateway. An agent reaches systems through MCP servers, and the gateway gives it one governed way to do so. The gateway also decides whether a call goes to a frozen copy of the data or to production.

The second is an agent runtime, which runs the agent at scale, the same way in evals and in production. With both in place, her test calls can be routed by the gateway to the frozen copy, while the agent runs in the runtime that it will use after launch.